A ticketing MCP server that Omar connects to his agent keeps asking which project a ticket belongs to. The answer never changes for his team, and he would like code to supply it.

The TypeScript Claude Agent SDK exposes such requests through the `Elicitation` hook, whose input includes `mcp_server_name`, `message` and an optional `requested_schema`. The hook's `hookSpecificOutput` can set `action` to `"accept"`, `"decline"` or `"cancel"`, and `content` to a `Record<string, unknown>`:

```typescript
return {
  hookSpecificOutput: {
    hookEventName: "Elicitation",
    action: "accept",
    content: { project: "mobile-app" },
  },
};
```

The `project` key stands for whatever Omar's server asks for. An `ElicitationResult` hook offers the same two output fields, `action` and `content`, under `hookEventName: "ElicitationResult"`. Both fields are optional for both events.